Combining a document and a question in one user turn means giving the message more than one content block. With the Claude API C# SDK, the outer `Messages` property accepts the short bracket syntax, but the `Content` property of the message does not: brackets there stop the build with error CS9174. Spell out the list type instead, as `new List<ContentBlockParam> { ... }`.

```csharp
Messages =
[
    new UserMessageParam
    {
        Content = new List<ContentBlockParam>
        {
            new DocumentBlockParam { Source = new PlainTextSource("The shop opens at nine.") },
            new TextBlockParam { Text = "When does the shop open?" },
        },
    },
],
```